**Q: Reviewing a PR: an ES module `.ts` file builds a path with `path.join(__dirname, "image.png")` before sending the image to the Claude API. Anything wrong?**

Yes, ask for a change. `__dirname` and `__filename` are both undefined in ES modules, so `path.join(__dirname, ...)` should never appear in an ESM `.ts` file. The failure arrives at runtime, when the line executes and throws `ReferenceError: __dirname is not defined`.

If the author wants the folder that contains the script, they can derive it from `import.meta.url`:

```typescript
const here = path.dirname(fileURLToPath(import.meta.url));
```

If the file is meant to be found relative to the current working directory, a bare relative path such as `fs.readFileSync("./image.png")` is enough.